**`claude plugin test` became stricter in 2.1.292**

`claude plugin test` changed how it treats two situations in Claude Code 2.1.292, released October 6, 2026. The first is an `expect` that fails inside a hook the test itself registered. The second is a stub answer that the engine refuses. Each of these had passed silently before, and each was changed to fail the test.

```
claude plugin test
```